Every time the CI pipeline finishes, a release manager copies the result from his browser into Claude Code. He has heard that sessions can now receive messages and hopes the CI system can simply message his session.

The Claude Code feature for this need is Channels, which pushes external events, such as CI results or chat messages, into a session. Cross-session messaging serves a different purpose: its message is a piece of text that one Claude writes to another, from one of the user's Claude Code sessions to a second one.

The sender decides the choice. An event from an outside system calls for Channels. If the tests were running inside another of his Claude Code sessions, cross-session messaging would fit, and he could have that run report back to the session he is watching. Cross-session messaging requires v2.1.224 or later on macOS, Linux and WSL 2, or v2.1.234 on native Windows or later.